**Q: Streaming is on our roadmap, but today our Claude app returns only complete responses. Is it worth optimizing TTFT ahead of time?**

The measurement won't tell you much yet. Time to first output (TTFT) is the wait until the first text or tool call appears, after any thinking, and it is best when someone watches the output stream. In an app that doesn't stream, first-output timing means little until the app does. The choice of metric follows how the user experiences the wait, and your users currently wait for the whole thing. That points to time to last token (TTLT): the time until the full task is finished, every model call and tool run included. Once streaming ships and people watch replies arrive, TTFT becomes meaningful.